# Training the Whole Organization on Claude Enterprise

Deploying Claude Enterprise is a technical milestone, but adoption depends on whether people know how to use Claude well. A structured training program carries users beyond initial curiosity into productive, habitual use. It also lightens the support load on IT and on champions, the enthusiastic early adopters who help their teams take up the tool.

The program begins with All-Staff 101 Sessions. These workshops last 30–60 minutes and cover navigating the interface, writing effective prompts, and using core features such as Projects and Artifacts. They run at launch and are repeated for each cohort of new hires.

The two core features deserve clear definitions in the session. Projects organize conversations by topic, client or workflow, keep context across those conversations, and can be shared with team members. Artifacts are where users build and revise documents, code, analyses and visualizations within a conversation, and they can be exported and shared afterward.

Office hours give users a place to continue after the workshop. They are drop-in sessions, held weekly or biweekly, where people bring real work and champions give hands-on help. Their value is greatest during the first 30–60 days.

An organization that uses an LMS (learning management system) can add tracking to all of this. Packaging Claude training into trackable courses lets administrators monitor enablement coverage. Completion of a course can also be tied to access or to feature rollout milestones.